**Our admin generated a key in the Bedrock console for Mantle. Which setting does it go in?**

Put it in `inferenceBedrockBearerToken`. In Claude Desktop on 3P (third-party inference), this string key holds a static bearer token for inference, and the in-app configuration window labels it **AWS bearer token**. It has been available since version 1.2581.0. For the Bedrock Mantle provider, Amazon Bedrock's Anthropic-native API surface, the Amazon Bedrock API key from the console is the Mantle token, and this setting carries it.

Where a provider supports profile or helper-script credentials, prefer those over a static token. Mantle has no named-profile support, but it does accept a credential helper (`inferenceCredentialHelper`), an executable that prints the bearer token to stdout at runtime.